**Q: A colleague told me `/update-config` in Claude Code eats about 93,000 tokens of context. Is that still so?**

That figure is out of date. Claude Code 2.1.326 reduced the context that `/update-config` uses in the terminal from 93,000 tokens to about 13,000. The release also trimmed what appears when a settings edit is rejected: it now quotes only the settings that were changed. The roughly 13,000-token figure applies to the terminal, which is where the improvement was listed.